Every mix in a road-trip playlist app is supposed to hold exactly ten songs. To force the count, the developer wrote the following and got a 400 error from the Claude API:

```json
{ "type": "array", "items": { "type": "string" }, "minItems": 10, "maxItems": 10 }
```

With structured outputs, which shape Claude's JSON according to a schema, one array constraint is available: `minItems` set to 0 or 1. A higher `minItems` is rejected, and so is any other array constraint, `maxItems` included. The schema can still rule out an empty playlist:

```json
{ "type": "array", "items": { "type": "string" }, "minItems": 1 }
```

The app then asks for ten songs in its prompt and counts the returned items itself before saving the mix. On Claude 5.5 and earlier models, some schema rules and limits are different.